Create External Key (beta) on Google Cloud (Anthropic managed) adds an external key config to the caller's organization. Its full curl command consists of the project-scoped URL at `claude.googleapis.com`, the content type and version headers, a Google access token from `gcloud`, and a JSON body. The sample body describes an AWS KMS key and binds it to a user profile, a binding that cannot be changed later.

```bash
curl https://claude.googleapis.com/v1/projects/$ANTHROPIC_GOOGLE_CLOUD_PROJECT/locations/global/claudeOrganization/invoke/v1/organizations/external_keys \
    -H 'Content-Type: application/json' \
    -H 'anthropic-version: 2026-10-21' \
    -H "Authorization: Bearer $(gcloud auth application-default print-access-token)" \
    -d '{
          "provider_config": {
            "kms_arn": "arn:aws:kms:us-east-1:111122223333:key/abcd1234-5678-90ab-cdef-000011112222",
            "type": "aws"
          },
          "user_profile_id": "uprof_01SDCCSbTxrXDpWc1phhtcfK"
        }'
```